Celayix is a plugin listed in the Claude marketplace and made by the company of the same name, Celayix. It lets a user query Celayix workforce management data directly from the LLM (large language model). The data it covers falls into seven categories: employees, shifts, customers, sites, services, time off and qualifications.